A person may ask for a picture to be sharpened, enhanced, enlarged, upscaled or made higher resolution, whether for print or for a large screen. The Claude marketplace listing for the Image Upscaler plugin, which works on images from a MegaScenes library, describes a component meant for any of these requests, with the output delivered as a finished file. That component is named image-upscaler.